Coordinators at a catering company each want a summary of their own Slack channels. The developer's prototype keeps tokens in a private database and sends one along with every call.

Claude Managed Agents (beta) replaces that store with vaults. A vault is the collection of credentials associated with one end user, registered once and then referenced by ID. To let a session act with a coordinator's stored credentials, the developer passes that person's vault ID in the `vault_ids` list when creating the session. In Python:

```python
session = client.beta.sessions.create(
    agent=agent.id,
    environment_id=environment.id,
    vault_ids=[vault.id],
    title="Alice's Slack digest",
)
```

The vault reference is a per-session parameter, so one agent defines the product and each session identifies the user. Vaults are workspace-scoped: any API key with workspace access can reference them at session creation, and deleting the vault or credential revokes access.